### Preflight check before creating a capped session

*Writing a validator that runs before we create budgeted sessions. Which model references should it inspect?*

A budget in Claude Managed Agents (beta) can track only consumption the platform can price, so three places must use a model with a public list price:

1. The session's agent.
2. Every agent in the `predefined_agents` list of `subagents` or `workflows`. The list is named `predefinedAgents` in Java and PHP and `PredefinedAgents` in C# and Go; C# and Go also write `Subagents` and `Workflows`.
3. The advisor set in the agent's multiagent configuration.

If any one of them uses an unpriced model, the create request is rejected with a 400 error stating that no list price is available for the model.